The reasoning behind advancing or relegating an official Model Context Protocol (MCP) SDK should be on record in GitHub Discussions. Every official SDK should carry a published tier and pass the conformance suite on its default branch. Whenever a specification version is released, support for it should ship in Tier-1 SDKs inside the window that their tier demands. Taken together, these three outcomes are the criteria by which the MCP SDK Working Group measures its success.